Owen writes a newsletter and uses Claude Code to assemble his reading lists. For every link he wants to credit the writer and note when the piece appeared, and for videos he wants to say who posted them and how long they run. He used to open each link himself and paste those details into the chat.

WebFetch, the Claude Code tool that retrieves a web page for Claude, began supplying these details in version 2.1.359, released January 5, 2027. For a page, WebFetch includes its authors and dates. For a YouTube video, it includes the channel, date, length and description. Owen can give Claude his links and ask for a list with bylines, dates and running times, and Claude can draw on what WebFetch returns.